A freelance web developer named Greg keeps a second terminal window open just to check what has changed in his project while Claude Code works. He flips between the two windows after every request.

The `/diff` command in Claude Code shows the changes in the working tree without leaving the session. Greg sees the edits Claude has made so far alongside anything else he hasn't committed, including his own stylesheet tweaks from the morning.

What opens depends on the active renderer. In fullscreen rendering, `/diff` opens the diff panel beside the conversation, and it stays open and updates while he keeps working. The panel needs a git repository, a terminal at least 110 columns wide, and Claude Code v2.1.287 or later. In the classic renderer, `/diff` opens the diff dialog above the prompt, which he closes when he has finished reading.